**Our rule has always been to attach new user input to whatever tool results go out next. Does that still hold up with async tools?**

Reconsider it. On the Claude API, with a model that supports async tools, Anthropic recommends text that tells Claude to respond to the user, and you append it to your answer to a `wait` call while a call stays running. If the user's message shows up while Claude is calling other tools, no wait answer exists to carry that text, and Claude's reply often doesn't reach your application.

When the message isn't urgent, keep it. Send it once Claude makes a response whose only call is `wait`, or once Claude ends its turn.